**Q: My law-student profile says LIMITED DATA. That means the other skills are locked until I upload more, right?**

They are not locked. The LIMITED DATA note, which the cold-start-interview skill of the law-student plugin in Anthropic's claude-for-legal repository adds when you shared fewer than 10 materials, says: "Downstream skills will operate but outputs will be thinner." It then names three specific effects. The outline builder doesn't have your format yet. The exam forecast has thin signal on your professors. The IRAC grader, which gives feedback on your practice essays, won't know your writing patterns. To sharpen those outputs, the note suggests gathering more outlines, graded essays or old exams and re-running `/law-student:cold-start-interview --redo`.